**Q: How do I stop users from keeping their machines awake through Claude Desktop on 3P? Is there an admin setting?**

There is: the `keepAwakeEnabled` configuration key. In Claude Desktop on third-party (3P), it either allows keep-awake for your organization, or blocks it and hides its toggles.

Keep-awake is what a user turns on with **Keep computer awake** under **Settings > Desktop app**. While Claude Desktop is open, the device then doesn't go to sleep when idle, although closing a laptop's lid still puts it to sleep.

Weigh the effect on scheduled tasks before you block it. Scheduled tasks that run locally need the device awake with the app open, and a task that misses its time runs once after the device wakes.